A new hire at a university help desk opens a set of instructions and cannot tell who maintains them, how often the job is done, or whether they are years out of date. Her supervisor wants future documents to answer those questions at the top. The template of the `/runbook` skill in Anthropic's Operations plugin begins that way:

```markdown
## Runbook: [Task Name]
**Owner:** [Team/Person] | **Frequency:** [Daily/Weekly/Monthly/As Needed]
**Last Updated:** [Date] | **Last Run:** [Date]

### Purpose
[What this runbook accomplishes and when to use it]
```

The header names the task and its Owner, which is a team or a person. Frequency is daily, weekly, monthly or as needed. Two separate dates follow: Last Updated and Last Run. The Purpose section then says what the runbook, a step-by-step procedure for a recurring task, accomplishes and when to use it.